When people in a third-party (3P) deployment of Claude Desktop can't sign in to Google connectors, one cause to check is the organization's own Google OAuth client. Google turns away a client that lacks the marking for AI agents, which an administrator applies in the Google Cloud console. To draw attention to this, Claude Desktop v20.3155.1, released on 2026-12-24, put a reminder about it in the Setup window.